**How do I pull up a message that Anthropic flagged for us to review?**

Call the Get Review Item endpoint of Anthropic's beta Compliance API, putting the review item's ID in the path:

```
GET /v1/compliance/review/items/{item_id}
```

What comes back is the message that Anthropic flagged for your organization to review, with both its request and its response. One condition changes how you make the call. When the message was recorded with a user profile, send that profile's ID in the `anthropic-user-profile-id` header along with the request. The header instruction applies specifically to messages that were recorded with a profile.